**Q: The skill folders are committed and my agent runs fine. What's the last wiring step so a session can use them? Python, please.**

Mount the repository when you create the session. In Claude Managed Agents (beta), `client.beta.sessions.create` takes `agent`, `environment_id`, and a `resources` list, and a `github_repository` entry in that list does the mounting:

```python
session = client.beta.sessions.create(
    agent=agent.id,
    environment_id=environment.id,
    resources=[
        {
            "type": "github_repository",
            "url": "https://github.com/org/repo",
            "mount_path": "/workspace/repo",
            "authorization_token": "ghp_your_github_token",
        },
    ],
)
```

Nothing in this request is specific to skills. It's the ordinary repository mount, and the platform scans the root `.claude/skills` directory at session start. You can drop `mount_path`, in which case the repository appears at `/workspace/<repo-name>`. This works in cloud sandboxes only. Mount repositories you trust, because their skills load without review.